**Q: Recruiter screen versus hiring manager round in the job-post-builder sample guide: what's the difference?**

The sample interview guide comes from the worked example of job-post-builder, a skill in Anthropic's Small Business plugin, built around a made-up Senior Product Manager hire for a payments team.

Stage 1, the recruiter screen, assesses communication, baseline fit and logistics. Its questions focus on the candidate's career narrative and on logistics: compensation, start date and remote setup.

Stage 2, the hiring manager deep-dive, covers roadmap ownership, payments context and prioritization under constraints. It uses 5–6 behavioral questions, and each one carries 2–3 follow-up probes.